Thirty seconds per run and 64 runs at once are the default limits on the request hook in Claude Code's self-hosted Agent Proxy. The time limit can be any whole number of seconds from 1 to 240, chosen with `SELF_HOSTED_AGENT_PROXY_HOOK_TIMEOUT_SEC`. The number of simultaneous runs can range from 1 to 1024 through `SELF_HOSTED_AGENT_PROXY_HOOK_MAX_PROCESSES`. No hooks folder is preset; its location must be an absolute path, given in `SELF_HOSTED_AGENT_PROXY_HOOKS_DIR`.

```bash
# Example: longer runs, more of them at once
export SELF_HOSTED_AGENT_PROXY_HOOK_TIMEOUT_SEC=60
export SELF_HOSTED_AGENT_PROXY_HOOK_MAX_PROCESSES=128
```